**Finance wants Claude spend split by model. Where do advisor charges show up?**

*I run a Claude Haiku 5.5 executor with a Claude Opus 5.6 advisor on the Messages API and need one cost line per model.*

Build both lines from `usage.iterations[]`. With the advisor tool (beta, header `advisor-tool-2026-03-01`), the executor is the model doing the task, and each consultation of the advisor model runs as a separate sub-inference billed at the advisor model's rates. Those tokens are left out of the top-level `usage` totals, which reflect the executor only.

Group the array by `type`. Entries typed `"advisor_message"` are charged at the advisor model's rates, so they belong on your Claude Opus 5.6 line. Entries typed `"message"` are charged at the executor model's rates and belong on the Claude Haiku 5.5 line.